The annotation tools of the Zoom Cobrowse SDK, used for drawing on the shared screen, number six in the list given by the zoom-cobrowse-sdk skill of the partner-built Zoom plugin (GitHub repository anthropics/knowledge-work-plugins). They are a pen, which is persistent; a vanishing pen, whose marks disappear after 4 seconds; a rectangle; a color picker; an eraser; and undo/redo.